Mei built a small Zoom chat tool for herself, and her colleagues at the accounting office liked it enough that she now wants to turn it into a company-wide bot. She plans to flip one setting and wonders whether anything else needs checking.

The setting is the app management type on the Zoom app's **Basic Info** page, which is either User-managed (personal bots, individual tools) or Admin-managed (company-wide bots, notifications, helpdesk). The Team Chat setup guide in the Zoom plugin, in Anthropic's knowledge-work-plugins repository, flags that this type affects which features and scopes are available to the app.

For that reason the guide says that anyone who changes the type later should reconfirm the selected features and scopes. After switching to Admin-managed, Mei reviews her feature selections and the app's **Scopes** page again.